**What goes in `tunnel_domain` and the certificate SAN**

Configuring the proxy of an MCP tunnel stack on Claude Platform (research preview) involves filling in `tunnel_domain` and issuing a server certificate with the right subject alternative name (SAN). One value serves both purposes, and it looks like `abcd1234.tunnel.anthropic.com`. That value is the tunnel domain. Copy it from the Claude Console's tunnel detail page along with the other identifier every deploy path requires, the string beginning `tnl_`, which is the tunnel ID.